**`max_tokens` with thinking on**

Whenever thinking (the model's written reasoning) is on, the Claude API's `max_tokens` cap covers thinking and tool calls as well as text. A low cap can therefore end a request before any answer is written. Set the value high enough that real answers never reach it, and treat this stop reason as you would an error:

```
stop_reason: "max_tokens"
```